A dive shop's trip-briefing writer began as a Python script and is being rebuilt in Go. The Python version retries declined Claude requests on a backup model and has a setting that lists beta names. The developer searches the Go package for the same setting and finds nothing.

The setting is `betas`, an option of the client-side refusal fallback middleware (beta). It names the betas added to every request that the middleware handles, and its default is `fallback-credit-2026-07-01`. Python, TypeScript, C#, Java and Ruby offer it.

Go and PHP don't. Their middleware always sends `fallback-credit-2026-07-01`. If the Python script kept the default, the Go port sends the same beta with no configuration, and the line can simply be dropped from the rewrite.